**Our organizations are already enrolled in a few Anthropic access programs, the Cyber Verification Program among them. Will any of that clash with Enterprise Frontier Safeguards?**

The Cyber Verification Program won't clash, since it can be combined with Enterprise Frontier Safeguards (EFS, in beta). Your other programs need checking, because some Anthropic access programs can't be combined with EFS. Tell your Anthropic account team or Anthropic support which programs your organizations use.

If you're applying from a software vendor's link, keep one distinction in mind. Compatibility with EFS is a separate matter from the data retention exemption available on that route, and the exemption doesn't cover Cyber Verification Program requests.